**I just installed the Discord plugin for Claude Code and haven't set up any access rules. Where does it keep them, and is the bot open to anyone until I write a config?**

The bot is not open to everyone. The Discord plugin, from the anthropics/claude-plugins-official repository, stores its access configuration in `~/.claude/channels/discord/access.json`. When that file doesn't exist, the plugin acts as though the policy were `pairing` and every list were empty. The first DM the bot receives therefore triggers pairing: the unknown sender gets a 6-character code in reply, and the message itself is dropped. You approve the sender from your assistant session with `/discord:access pair <code>`, and after that their messages pass through. The `/discord:access` skill commands edit the file for you.